**How to add CKEditor 5 to a project with the CKEditor plugin for Claude**

The CKEditor plugin in the Claude plugin marketplace on claude.com exists to install, configure and integrate CKEditor 5, a rich-text editor offered in free and premium editions, in any JavaScript project. Using it comes down to a conversation with Claude.

1. **Check that your stack is the kind it addresses.** According to its listing, the plugin gives setup guidance for vanilla JavaScript and for popular frameworks, among them React, Vue, Angular, Next.js, Nuxt and Svelte. The listing presents these as examples and says there are more.

2. **Describe the CKEditor task to Claude.** Any CKEditor task qualifies, and the plugin then guides the process. The listing suggests prompts such as these:
   - "Add CKEditor 5 to my React app"
   - "Set up CKEditor with premium features in my Next.js project"
   - "Configure the CKEditor toolbar with image upload and markdown support"
   - "Troubleshoot my CKEditor integration — the editor isn't rendering"

3. **Let the plugin read the project.** The listing says the plugin knows how to detect an existing setup, specifically the Node version, the bundler and the framework, and that it adjusts its integration steps to match what it finds.

The four suggested prompts span a first installation, a premium setup, toolbar configuration and troubleshooting, so the plugin applies both to new integrations and to ones that already exist.